Some organizations are limited by Anthropic to billing customers, and for them a self-link stops working at publication. In general, a test user may link the app owner's own organization to a Linked billing app on Claude Platform (beta) any time before it goes live. Under the limit, that arrangement holds only in the **Testing** status, and requests billed through it after publishing come back with `linked_billing_required`.